**With dozens of agents running, how do people at ABC Legal keep an eye on what they're doing?**

Slack is where the supervision happens. ABC Legal's agents work under human supervision and post what they did, or what they recommend, to Slack, where people reply in threads and react with emoji. Hank, the company's internal code review agent, is one example. It posts every review to a shared Slack channel, and each entry names the pull request and the counts that came out of it. That makes the trail of what Hank decided public and searchable.